**Session rule in the Claude Enterprise Analytics API**

The Claude Enterprise Analytics API has a rule, announced November 20, 2026, for when a chat in Chat and Cowork unified counts as a session. A session starts the first time on a UTC day that Claude successfully runs a Bash command, creates a file, or edits a file in the chat, and it ends when that day ends. The previous rule counted a chat as a session after it moved into a Cowork cloud session (a sandbox where Claude runs code), including on later days. Uploading some types of files could cause that move.